`managedSourcesBehavior` set to `"first-wins"` is Claude Code's default when an organization delivers several managed settings sources to one machine. Claude Code selects one source by rank and reads most keys only from it. A specific group of cross-source keys is exempt, so a lower-ranked MDM policy or managed settings file can still set those. The exemption covers admin sources: remote settings, MDM or OS-level policies, and managed settings files. The HKCU registry on Windows is user-writable, so it does not count as an admin source.